On Tuesday morning, the server that screens prompts for a publishing house went down for twenty minutes. Lucas, the systems administrator on call, expected complaints that Claude had stopped working. None came: editors kept getting answers throughout the outage, and he wondered whether something was broken.

This is the default behavior of inference hooks, the generally available feature of Claude Enterprise plans in which Claude asks an organization-hosted server to allow or deny each prompt. When that server can't be reached, returns an error, or doesn't answer in time, the "Failure handling" setting decides the outcome. By default, the request goes ahead without a check, which is why the editors' prompts were answered. If the publisher prefers blocking, an Owner or Primary Owner can set "Mode" to "Block the request" under "Failure handling."